**I assume a memory store attached to an `anthropic_beta_deployment` is writable unless I say otherwise. Is that right?**

Yes. In the Anthropic Terraform provider, `resources.memory_store.access` sets the access mode for the mounted memory store, and it defaults to "read_write". The only other accepted value is "read_only", which mounts the store as a read-only filesystem. If the deployed agent should consult the store without changing it, set the mode explicitly:

```terraform
memory_store = {
  memory_store_id = "memstore_..."
  access          = "read_only"
}
```

Leaving `access` out of the block gives the same result as writing `access = "read_write"`.